**VAT registration certificate for non-US Claude customers**

A VAT registration certificate is the document that non-US Claude customers use to verify their primary business location when requesting a billing address different from their payment method address. The certificate must match the location being requested. The customer provides it when contacting Anthropic's Support team, which handles these requests. US customers use other documents instead.